A new Enterprise Frontier Safeguards (EFS) workspace on Claude Models on Google Cloud (Anthropic managed) should receive a limited kind of traffic at first. While its bucket selection has yet to take effect, send the workspace only test requests, and keep sensitive data out of them. The reason is storage: during that window, Sealed Safety Data, which is meant for your own bucket, might go to Anthropic-managed storage. EFS is in beta.